**Q: Our laptops already have an `allowedMcpServers` list in their managed settings. I assume anything I add in the Enterprise Admin Console's Claude Code JSON gets merged on top of it?**

It doesn't merge. An `allowedMcpServers` list in the JSON on the console's **Claude Code** page replaces the list in the computer's managed settings. Copy the computer's entries into your JSON so they aren't lost, and don't add a `serverUrl` entry of `*`, because that entry allows every remote MCP server.

Watch the entry types as you copy. Write each local server as a `serverCommand` entry, for example `{ "serverCommand": ["node", "/opt/example/mcp-server.js"] }`. As soon as your JSON list contains one `serverCommand` entry, Claude Code stops matching local servers by `serverName` entries.